`server_tool_use` blocks in a Claude Messages API response record the commands that Claude ran with the code execution tool, the sandbox where it runs Bash commands and edits files. They are interleaved with the tool result blocks for those commands, and Claude's text comes after them. Separately, the top level of the response has a `container` object, and its `id` can be reused across requests.